**A place to run and a reusable procedure**

An astronomy club's open-source telescope-planning project uses a Claude Managed Agents agent to summarize contributions. The maintainer needs to describe where the agent runs and package the club's pull-request summary procedure.

With `ant apply`, which belongs to Anthropic's `ant` CLI (2.18.0 or later) and syncs repo files to the Claude API, these two resources take different forms. The environment is a YAML file holding the environment create body:

```yaml
# environments/cloud.yaml
name: summarizer-env
config: {type: cloud, networking: {type: limited, allow_package_managers: true}}
```

This example asks for a cloud environment with limited networking and package managers allowed. The procedure becomes a skill: `skills/pr-summary/` counts as one because it is a directory with `SKILL.md` at its root.